# Decision guide: routing a Zoom Contact Center request in the Zoom plugin

`build-zoom-contact-center-app` is the Zoom Contact Center reference skill in the partner-built Zoom plugin for Claude, found in the anthropics/knowledge-work-plugins repository. It covers in-client Contact Center apps, web embeds for chat, video and campaigns, and the Android and iOS native SDKs. A set of rules called the routing guardrail decides which material Claude uses for a given request.

**Is the user building an app inside the Zoom Contact Center desktop client?** Claude stays on the Zoom Apps SDK path and uses `build-zoom-contact-center-app` together with the `zoom-apps-sdk` skill.

**Is the user embedding chat or video widgets on a website?** The request goes to the platform skill `web/SKILL.md`.

**Is the user integrating native SDK binaries?** Android work goes to `android/SKILL.md`, and iOS work goes to `ios/SKILL.md`.

**Does the user need Contact Center call-control or queue APIs?** Claude chains with the `rest-api` skill at `../rest-api/SKILL.md`.

Chaining means combining this skill with another skill in the plugin. Besides the guardrail, the skill keeps a chaining list organized by need:

| Need | Skill to chain |
|---|---|
| Auth and in-client app identity | `zoom-apps-sdk` and `oauth` |
| Contact Center REST workflows | `rest-api` |
| Cobrowse on web voice and chat channels | `cobrowse-sdk` |

A single request can match more than one rule. A developer who embeds a chat widget on a website and also wants cobrowse on that channel would be routed to `web/SKILL.md` for the embed, with `cobrowse-sdk` chained for the cobrowse part.